Consider an agent on Claude Opus 5.5 that inserts "run the tests before finishing" after step 3 and strips that line before step 4. Every thinking block after that spot becomes invalid, and the Claude API prompt cache stops matching there. The thinking-block loss also happens on Claude Opus 5.6, Claude Fable 5.1 and 5.2, Claude Mythos 5.1 and 5.2, Claude Sonnet 5.5 and 5.6, and Claude Haiku 5.5. Even though the reminder was meant to be temporary, prompt caching treats injecting and then removing it as a history edit.